If you can't get a connector reviewed, or a review you requested has been canceled, look at two possible causes. Did an edit to the OAuth app used by your live server start an app review? Does your Claude Console organization have a data setting like HIPAA readiness or a customer-managed encryption key? These are the two cases that cancel or stop a connector review request for sign-up from your connector, the beta feature that puts a **Continue with Claude** option in front of people adding your connector in Claude.